An IT administrator writing a help-desk ticket summarizer works in PowerShell and calls the Claude API through Anthropic's `ant` CLI. A colleague's bash terminal completes `ant` commands as he types, and the administrator wants the same thing in every window she opens.

`ant` includes a completion script for PowerShell, and two details differ from the bash form `ant @completion bash`. The `@completion` argument is written in single quotes, and the shell is named `pwsh`. This line loads completion:

```powershell
ant '@completion' pwsh | Out-String | Invoke-Expression
```

To make completion persist across sessions, she appends the generated script to her PowerShell profile, referenced as `$PROFILE`:

```powershell
ant '@completion' pwsh >> $PROFILE
```